# Recipe: counting Inference hooks prompts per account in Python

**Goal.** Your AI security server, the HTTPS service that returns allow or deny verdicts for Inference hooks in a Claude Enterprise organization, should tally how many prompts each account sends from each Claude product and model.

**Choosing the keys**

- Use `actor.id` for the account. It is a tagged identifier such as `user_01AbCd...` that is stable across requests for the same account. It can be null, as can `actor.email_address` and `actor.groups`.
- Use `source.application` for the Claude product. `source.client` would give the kind of app instead.
- Use `model` for the public model identifier, and `tenant_id` for the organization. Each is a string or null.

```python
from collections import Counter

counts = Counter()

def tally(frame):
    if frame.get("type") != "prompt":
        return
    key = (
        frame.get("tenant_id") or "unknown-tenant",
        frame["actor"].get("id") or "unknown-user",
        frame["source"].get("application"),
        frame.get("model") or "unknown-model",
    )
    counts[key] += 1
```

**Why the first line filters on `type`.** The top-level `type` names the event. Only `"prompt"` marks a governed inference request; `"tool_call"` marks a model response containing tool calls, and `"file"` marks a file covered by a file check. The early return also lets an unrecognized value pass without an error, in line with forward compatibility. The server still owes each of those frames a verdict.

**Fields this recipe avoids.** `session_id` is an opaque conversation identifier that may be null. It should never be parsed, and for Claude Code it is asserted by the client on a best-effort basis. `metadata` is skipped as well: it is a reserved string-to-string map that arrives as `{}` today, and a server should require nothing from it while tolerating its absence or any keys that show up.